**Pulling data in and sending results back**

Every month, a customer success lead named Omar builds an account review from data that his team keeps in Notion. Afterward he reopens Notion and types in the takeaways so that teammates can find them. Both the copying out and the copying back are manual.

Connectors in Claude for PowerPoint cover both directions. These are integrations with tools like Google Drive, Notion or Confluence that give Claude direct read and write access to those platforms. Claude can pull data from a connected source to build slides, and it can write back to that tool when the work is done. Omar asks Claude in the add-in to build the review from his Notion data. Once the deck is finished, he asks it to write the takeaways back to Notion.